Before pushing her customized Gmail labeling script to her team's repository, a junior developer named Aiko sees that the folder holds a few files besides the code, and she is unsure which of them should go along.

In the Accounting Email Listener, the Python script in the email-agent demo of anthropics/claude-agent-sdk-demos, two files contain sensitive data. One is `credentials.json`, the OAuth credentials downloaded from Google Cloud Console. The other is `token.pickle`, the Gmail authentication token created after the first run. Neither may ever be committed to version control. Aiko adds both to `.gitignore`, together with `processed_emails.json`, the file that tracks processed email IDs:

```bash
echo "credentials.json" >> .gitignore
echo "token.pickle" >> .gitignore
echo "processed_emails.json" >> .gitignore
```